Claude's threshold of 20 images, beyond which a stricter dimension limit covers all images in an API request, is measured across the whole request. Newly attached pictures count, and so do images resent from earlier conversation turns and images nested in `tool_result` content, such as screenshots returned to the computer use tool. Two platforms widen the count further: on Amazon Bedrock and on Claude Models on Google Cloud (Google managed), document blocks such as PDFs are included.